**Q: Do the Fable and Mythos models take a plain JSON schema too, or is that limited to the Claude 4 generation I started on?**

Fable and Mythos both do, and so do the 5-generation Opus, Sonnet and Haiku models. Beyond the supported Claude 4-generation models, structured outputs with a raw JSON schema (sent in `output_config.format` so the response follows it) work on these 14 IDs:

- Fable: `claude-fable-5-2`, `claude-fable-5-1`, `claude-fable-5`
- Mythos: `claude-mythos-5-2`, `claude-mythos-5-1`, `claude-mythos-5`, `claude-mythos-preview`
- Opus: `claude-opus-5-6`, `claude-opus-5-5`, `claude-opus-5`
- Sonnet: `claude-sonnet-5-6`, `claude-sonnet-5-5`, `claude-sonnet-5`
- Haiku: `claude-haiku-5-5`

Haiku has a single 5-generation entry, `claude-haiku-5-5`, while Mythos has four, including `claude-mythos-preview`.